Ten school handbooks of roughly 5,000 tokens apiece need indexing for a district's parent Q&A bot built on Claude. The developer wants to send them together and assumes that is fine, since no single handbook is long.

The bot uses `voyage-context-4` from Voyage AI by MongoDB, a third-party provider (Anthropic has no embedding model). It is a contextualized chunk embedding model, called with `contextualized_embed()`, whose chunk-level vectors capture full document context.

The assumption misreads the limit, which counts the total number of tokens across all inputs. That total can't exceed 32,000, and ten handbooks add up to about 50,000. The 120,000-token context length listed for the model applies only when `enable_auto_chunking` is set to `true`. The developer can set that parameter or divide the handbooks among calls that each stay within 32,000 tokens. The same rule holds for the previous-generation `voyage-context-3`.